Priya handles press relations for a regional bakery chain, and she wants to look through news coverage and social chatter from inside Claude instead of switching to another window. She wonders whether anything on offer covers both kinds of material.

The Claude marketplace lists a plugin called Meltwater, at claude.com/marketplace/plugins/meltwater. Its one-line description reads: "Search and analyze billions of news articles and social posts". That matches her need, since it names both news and social material, and both searching and analysis.

One condition decides whether she can use it. The Meltwater plugin requires an active Meltwater subscription, so Priya first checks whether her company has one. The listing page carries an "Add to Claude" link, which opens in a new tab.